**Q: Our people sign in with hardware security keys and passkeys. Since Claude Desktop has a sandbox, won't those be unreachable during AWS sign-in?**

They're reachable, because the sign-in doesn't happen in the sandbox. For in-app AWS sign-in in Claude Desktop on 3P with Amazon Bedrock, where users sign in through IAM Identity Center from a **Sign in with AWS** page, the browser flow runs on the host, outside the sandbox.

As a result, it uses the user's existing identity-provider session and any security keys or passkeys configured on the device. The app opens the AWS access portal in the system browser, and IAM Identity Center redirects the user to whichever identity provider you have configured.